# Decision guide: deploying the commit-and-push Stop hook in a Claude Code self-hosted environment

Self-hosted environments run Claude Code cloud sessions on runners you operate and are in public beta on Team and Enterprise plans. These questions cover the reference `Stop` hook, `stop-hook-nudge.sh`.

**Do you need it?** The runner installs no such hook. Add the script if you want Claude prompted about uncommitted changes or unpushed commits when it finishes responding, so that releasing an idle session doesn't lose work and **Create PR** on claude.ai/code can activate.

**Runner level or repository level?**

| Choice | Script location | Settings |
| :- | :- | :- |
| Runner level, no repository changes | `~/.claude/hooks/` on the runner host | Merge the Stop hook block into `~/.claude/settings.json`; the runner seeds both into every session |
| Repository level | Committed to `<repo>/.claude/hooks/` | Change the command path in settings.json to `$CLAUDE_PROJECT_DIR/.claude/hooks/` |

**Will sessions be resumed?** If so, put `--push-outcome-on-release` on every runner in the environment, not just some. A resumed session then picks up from the commits Claude pushed to its branch. The flag has limits, and a deployment behind a self-hosted Agent Proxy should check the proxy's Git and GitHub limits first.

**Is the Bash sandbox enough protection?** No. The script runs outside Claude Code's Bash sandbox, so it hardens its own git calls:

```sh
GIT_OPTIONAL_LOCKS=0
export GIT_OPTIONAL_LOCKS
git() { command git -c core.fsmonitor= -c core.hooksPath=/dev/null "$@"; }
```

This avoids some git features that can launch a program named in the checkout's git settings, while others remain. Isolate sessions as part of hardening the deployment instead of relying on the sandbox alone.